A food-delivery company reorganizes its incident rotation. The developer plans to demote the package of access Claude uses for on-call work into a regular one and keep it for reference. The change is refused, although a teammate attached that same package to another channel an hour earlier without trouble.

Both results follow from Claude Tag read-only mode, part of the beta Claude Tag API for Claude Enterprise organizations only. The package is the on-call Bundle, and a Bundle holds items such as instructions, repositories, plugins, credentials, and domains. While the mode is on, people can attach, detach, and delete the on-call Bundle wherever it is attached.

Changing its type is the refused step, in both directions: turning a normal Bundle into the on-call Bundle, and turning the on-call Bundle back into a normal one. An organization owner gets the same refusal.